Enterprise Frontier Safeguards (EFS), Anthropic's beta Zero Data Retention offering, is not a HIPAA-eligible service. It is also not covered under an organization's Business Associate Agreement (BAA). For both reasons, protected health information (PHI) must not be sent to a Claude workspace that uses EFS.